**Cloud identity of the self-hosted Agent Proxy VM**

The VM that runs the self-hosted Agent Proxy, the public beta proxy used by Claude Code self-hosted runners, has two acceptable options for its cloud identity. It can have none at all, or it can have an identity of its own that holds only what the proxy needs. The cloud's default account is not a suitable identity for this VM.